A school district's IT desk runs a Ruby tool that passes the morning's open tickets to a Claude session for a digest. To know which step triggered which call, its author has been writing a log line by hand just before and just after each send.

An OpenTelemetry span, a named and timed unit of work in a trace, replaces those log lines. With the Anthropic Ruby SDK, the pattern is to open a block on the application's own tracer and send the session event inside it:

```ruby
tracer.in_span("summarize_issues") do
  # ... send the session event ...
end
```

The call that goes in place of the comment is `client.beta.sessions.events.send_`, found under the client's `beta` namespace. Because it runs within the block, `summarize_issues` contains the SDK span, and the SDK span contains the Claude API span.